A firmware engineer asks for her stopped scan to go on. Claude Code rejects the attempt and prints advice on what to do next.

The Claude Security plugin's continue-scan recipe tells Claude to follow none of that advice when the resumed `Workflow` call is refused. The response depends on the reason. If the run is still running, Claude stops nothing and waits for its result. If the run has not exited yet, she is told to type `/claude-security continue the scan` again in a minute. A journal that is not on disk means Claude says only the session that ran the scan can continue it. Where she, the permission mode or the classifier did not allow the call, Claude removes nothing and says the scan can still be continued once that call is allowed. Any other reason leads to "No way on", the ending where Claude explains why the scan cannot continue.